Getting from the Google Play Store app to an updated Claude app takes four taps once the store is open. The first is on the profile icon at the top right, and the second is on "Manage apps & device." Third comes "See details," found under Updates available. The fourth tap goes to the "Update" button beside the app's name. Together with opening the store, this sequence is the manual update procedure for Claude for Android.